A team lead named Tomás wants several streams of work moving at once on his repository, but he has three separate worries: edits clashing, one large job that needs dividing, and discoveries made in one terminal never reaching another.

Claude Code offers several ways to run Claude in parallel, and each worry maps to a different one:

- **Git worktrees** isolate file edits. A worktree is a separate working directory with its own files and branch, so sessions in different worktrees don't touch the same copy.
- **Subagents** divide work up within a single session.
- **Cross-session messaging** lets Claude hand findings from one session to another across your worktrees.

Tomás picks worktrees for the clashing edits, subagents for the large job, and cross-session messaging for sharing discoveries. He doesn't have to choose between the first two, because worktrees and subagents can be used together.